**Controlling cost without seats or spend limits**

Seats and claude.ai spend limits don't exist once an organization runs Claude Desktop on a third-party provider (3P). For budgets, alerts, and quotas, admins use what their cloud provider offers. Inside the app there is also a token cap that applies per user, per window, and per device. It can't serve as a ceiling on the provider's bill, since cached tokens fall outside the count. The cap is `inferenceMaxTokensPerWindow`, and it takes effect only when the admin also sets `inferenceTokenWindowHours`.